The developer of a game-asset build pipeline picked the automatic setting for tool approvals and skipped writing any approval code, assuming the agent would never stop to check. Then a run paused. The Claude Managed Agents toolset (beta header `managed-agents-2026-04-01`) was configured like this:

```json
{
  "type": "agent_toolset_20260401",
  "default_config": { "permission_policy": { "type": "auto" } },
  "configs": [
    { "name": "web_fetch", "enabled": false },
    { "name": "web_search", "enabled": false }
  ]
}
```

A tool call gets `"evaluated_permission": "ask"`, meaning it waits for the client's answer, in two cases. One is a permission policy of `always_ask`. The other is a policy of `auto` when no determination was reached. An agent on `auto` can therefore still pause, and the pipeline needs code that POSTs a `user.tool_confirmation` event with `result` `allow` or `deny` to `/v1/sessions/$SESSION_ID/events`. If the build runs unattended, that code answers `deny`.